**Settings error messages in the self-hosted Managed Agents server log**

The server log of a self-hosted Claude Managed Agents server records settings errors as messages that contain recognizable text, such as `a key is written twice` or `the server answered 535`. Search for a fragment of that text, because the full line can hold more. On Docker Compose, this command prints the log:

```
docker compose logs migrate cma-server
```

Errors about mail settings also appear in the output of the `check-mail` command. Once the setting is corrected, the server has to be restarted.